A technical writer is cataloging what a notification add-on exposes to Claude. She has grouped the entries for endpoints, subscriptions, sounds and logs, and five names are left over that fit none of those headings.

In the Vybit Notifications plugin, which integrates Claude with the Vybit notification platform, the remaining tools are these:

```
peeps_list
peep_get
peep_create
meter_get
get_current_time
```

The plugin's Claude marketplace listing gives these as names only, with no individual descriptions or parameters. Its overall description says that the plugin can manage access permissions and monitor API usage, among other abilities, but it does not assign those abilities to particular tools. Her catalog can therefore record the five identifiers exactly, noting the plural in `peeps_list` and the singular in `peep_get` and `peep_create`.